**Q: I maintain some legacy code myself, so I'm curious about the Era Online revival from Code w/ Claude 2026. I assume Claude just started translating the old Visual Basic into something modern straight away?**

No, the port came last. According to the Code w/ Claude 2026 session "Era Online: Resurrecting a 1999 MMORPG with Claude Code", the work went in three steps. Claude was first allowed to explore the original game, a 1999 massively multiplayer online role-playing game written in Visual Basic 6. Next, Claude built its own tools. Only after that did it port the game to a modern stack. The session description says the port happened "with remarkably little friction".